**The empty `thinking` field**

The `thinking` field inside a `thinking` block of a Claude Messages API response is empty when the request doesn't ask for a summary of the thinking. The thinking is still billed as output. An example multiple-choice response from `claude-opus-5-6` contained this block followed by the text `C`, and its `usage` showed `output_tokens` of 31:

```json
{
  "type": "thinking",
  "thinking": "",
  "signature": "EosnCkYICxIMMb3LzNrMu..."
}
```

Setting a lower effort level uses fewer tokens.